**Task budgets cover the loop, not the single request**

A task budget in the Claude API sets a target for a whole agent loop. It differs from `max_tokens` in scope and in strictness. `max_tokens` is a hard limit on output that Claude doesn't write past, and each request in a tool loop has its own. The task budget spans all of those requests and works as a target for the loop overall.